## File arguments belong on a new tool

A file argument, an MCP tool argument marked with `x-mcp-file` that takes a user's file from Claude, should be added to a new tool. It depends on the experimental `io.modelcontextprotocol/files` extension, and a client without that extension can't reliably fill it. Adding one to a tool that people already use can therefore break that tool. A connector that starts accepting PDFs, for example, would define a separate tool such as `save_to_folder` and put the file argument there.